**I was going to set our Claude agent's call cap at the average call count. Reasonable?**

That is likely too low. A limit on tokens, calls or seconds belongs above what healthy tasks need. Before choosing a value, go through your recorded Claude API tasks and count two things: how many the limit would have ended, and how many of those were answered right. The second count shows the good answers you would lose. Then check the limit on your eval (your set of graded tasks), because both kinds of limit have a cost. A signal the model can see, like a last-call message, creates pressure to finish that can cost quality. An enforced stop, like the cap, costs an answer whenever it fires.